**Design note: regional prefixes and default versions on the Amazon Bedrock Invoke API**

*Scope.* This note covers Claude Code running through the Invoke API. Amazon Bedrock inference profile IDs carry a prefix, either regional like `us.` and `eu.` or `global.`.

*The default can depend on the prefix.* Claude Code can keep an older model version under a regional prefix. For an EU or Asia Pacific prefix, Claude Opus 5.5 stays the default Opus until the account lists Opus 5.6 under a regional prefix, and Sonnet 4.5 stays the default Sonnet until Sonnet 5.6 is listed the same way. A user who sees `<model> would run outside your AWS region` is in a session that uses an older version.

*This behavior doesn't rule out `global.` routing.* Requests can still reach a `global.` inference profile. Examples include:

- A user, or their settings, chooses a later model version by its Anthropic model ID.
- The account has Opus 5.5 and 5.6, or Sonnet 4.5 and 5.6, only under `global.`.
- The startup checks, in which Claude Code verifies model access, time out while the prefix is neither an EU nor an Asia Pacific one.

Pinning a model ID is the way to control the prefix in terminal sessions.

*A change of default brings a retention condition.* Opus 5.6 is the default Opus model where the AWS region offers it, and it is a Covered Model. It runs only in a data retention mode that retains prompts and responses, unless Anthropic or AWS has confirmed that the account can use it with zero data retention. Settle the account's retention status before deploying.